**Mid-conversation tool changes: thirteen supported models**

Mid-conversation tool changes, the Claude API beta that adds and removes tools between turns while the cached prefix survives, supports thirteen models. They are Claude Opus 4.8, Claude Opus 5, Claude Opus 5.5, Claude Opus 5.6, Claude Fable 5, Claude Fable 5.1, Claude Fable 5.2, Claude Mythos 5, Claude Mythos 5.1, Claude Mythos 5.2, Claude Sonnet 5.5, Claude Sonnet 5.6 and Claude Haiku 5.5. Claude Sonnet 5 is explicitly excluded. Requests need the beta header `inline-tools-2026-09-15` or `mid-conversation-tool-changes-2026-07-01`.